**`name` in a Claude plugin manifest**

The `name` field in `.claude-plugin/plugin.json` is a Claude plugin's permanent identity. People install the plugin and refer to it by this value, so it should be specific to the product and must never change after release. It is separate from `displayName`, which is the label and can be edited:

```json
{
  "name": "expense-reports",
  "displayName": "Expense Reports"
}
```

In this excerpt, `expense-reports` stays fixed while the label is free to change.